A summarization call in the Claude API can end with no summary at all when its token allowance runs out. This affects on-demand compaction (beta `compact-2026-09-04`), where an application sends `compaction` of type `summarize` to have Claude condense a conversation. The allowance covers more than the summary text: thinking done ahead of the summary draws from it too. A developer therefore has to leave room for both. The setting that controls this allowance is the request's `max_tokens`.